**New admin here. The Claude Desktop policy deployed fine, but the app on my test laptop acts as if nothing changed. Do I just wait?**

Restart the app first. Claude Desktop applies the policy keys when it starts, so quit it on the managed computer and open it again before you check whether the policy loaded.

The Claude Desktop policy is the set of settings your device management tool installs, as a configuration profile on macOS or registry values on Windows. The restart matters for all four keys in Anthropic's sample for Cowork (local mode) under the HIPAA configuration on Claude Enterprise: `forceLoginOrgUUID`, `isLocalDevMcpEnabled`, `isDesktopExtensionEnabled` and `otlpContentCapture`. Run your checks on each key only after the app has reopened.